# The consult rate

The advisor tool, a beta feature of Claude Platform, lets an executor model call on a frontier model for plans and corrections. The consult rate is how often the executor actually does so. It sets a limit on the tool's value, because an advisor that is not asked cannot help. Wherever Anthropic's measurements found an executor that rarely or never consulted, the pairing scored within run-to-run noise of the executor alone, or below it.

Two benchmarks illustrate this. On GPQA Diamond, Claude Haiku 5.5 and Claude Sonnet 5.5 ran at default effort with Claude Opus 5.5 as advisor and without a system prompt asking for consultations. Across 198 questions neither called the advisor once. Their scores were within noise of their solo results, yet Haiku 5.5 cost 12% more per question and Sonnet 5.5 cost 25% more. On Chartography, Claude Opus 5.5 at `low` effort consulted a Claude Fable 5.1 advisor on 1 of 300 tasks. It scored 61.7, which was 7 points under the executor alone and beyond run-to-run noise, for about the same cost.

A low rate has two remedies. When the rate collapsed after the executor's effort was lowered, restore the effort. Measurements on earlier models with SWE-bench Pro found a pairing that consulted on most tasks at default effort, consulted on few at lower effort, and then fell below the executor alone at its default effort.

When the executor simply seldom consults, add a system prompt that asks for consultations and measure again afterward. The prompt is not guaranteed to work: on 20 SWE-bench Pro problems, Anthropic's suggested wording made no clear difference for Claude Sonnet 5.5.